Arjun, a solo founder, was planning his day at Code w/ Claude 2026 Tokyo with two wishes: to see something shown live, and to get time for his own questions. His worry was that both would need a reservation and would crowd out the talks he had circled.

The agenda treated the two differently. Demos and office hours both ran all day, but only one had to be arranged ahead of time. For a demo, attendees could simply drop by between sessions. For office hours, they had to sign up in advance. Arjun's plan followed from that: book office hours first, since turning up unannounced was not the listed route, and fit demos into gaps, such as the one between a talk ending at 10:30 and the next starting at 10:45 Japan Standard Time.